**If Claude API lists come back in pages, do I have to track cursors to count all my Message Batches in Python?**

No cursor handling is needed. List methods in the Claude API are paginated, but the Anthropic Python SDK lets an ordinary `for` loop run through the items of all pages, fetching more pages automatically as needed:

```python
from anthropic import Anthropic

client = Anthropic()

all_batches = []
for batch in client.messages.batches.list(limit=20):
    all_batches.append(batch)
print(len(all_batches))
```

The loop doesn't stop after 20 items, because the SDK keeps requesting further pages. In async code, with an `AsyncAnthropic` client, write `async for batch in client.messages.batches.list(limit=20):` inside an `async def` function and keep the loop body the same.